A message like "File created successfully at: /memories/rules.md" is what Claude receives, inside a `tool_result` block, after an application on the Claude API has saved a note for it. Two things happen before that confirmation goes out. The application confirms that the requested path stays within the memory folder, and only then stores the contents of `file_text` in the actual file corresponding to that path. Check, write and reply: this sequence is the developer's side of the `create` command in the memory tool.